Searching patents by concept from inside an assistant, instead of by keyword, is the job claimed by one plugin in the Claude marketplace. Its stated scope covers three kinds of search: prior art, claims and portfolios. That plugin is Patlytics, whose marketplace listing calls its patent search concept-level and AI-native and says that it relies on semantic matching.